**Q: What do I have to `#include` to capture raw screen share frames with the Zoom Meeting SDK on Windows?**

Five C++ headers are required, according to the screen share raw data capture example in the partner-built Zoom plugin from Anthropic's knowledge-work-plugins repository. One sits at the top level, two are under `meeting_service_components/` (sharing and recording), and two are under `rawdata/`:

```cpp
#include <meeting_service_interface.h>
#include <meeting_service_components/meeting_sharing_interface.h>
#include <meeting_service_components/meeting_recording_interface.h>
#include <rawdata/zoom_rawdata_api.h>
#include <rawdata/rawdata_renderer_interface.h>
```

The recording header is on the list even when the goal is only to read share frames. The example calls `StartRawRecording()` on the recording controller first, noting that raw data access requires it.